**"Open in new window" and Auto save (Claude Desktop v2.37337.1)**

"Open in new window" was added for chats in Claude Desktop v2.37337.1 (2026-10-13); it lets a conversation stay open in its own window beside the main window. The same release brought Auto save to the Files pane editor in Code. Auto save can be switched off with an option in the pane menu.